An agent in Claude Managed Agents (beta) can declare up to 20 Model Context Protocol (MCP) servers, so a developer needs to know which one has failed. When a server cannot be reached or refuses its credential, the session reports the server's name in `mcp_server_name` and adds a `retry_status` field. Both values arrive in a `session.error` event, which is the event to watch for these failures.